**ID references in `ant apply` files**

`ant apply`, the Anthropic CLI command that syncs Managed Agents resource files, normally links resources by relative file path. When the target is a resource that these files do not manage, the reference is its ID instead, such as `agent_01...` for an agent or `env_01...` for an environment. Any other value is sent as written. A deployment file using an unmanaged environment contains:

```yaml
environment_id: env_01...
```